**Q: One of our project tag keys was archived a while back. I assumed that means I can't look it up through the Claude API anymore. Is that right?**

No, archived keys can still be retrieved. The Get Project Tag Key endpoint, part of the Claude API's beta organization endpoints, returns a single tag key whether it is archived or not:

```
GET /v1/organizations/apps/project_tag_keys/{project_tag_key_id}
```

Put the key's ID in place of `{project_tag_key_id}`. Archiving limits what can be changed: values cannot be added to an archived key, and a project's value for it can only be removed or sent back unchanged. Reading the key by its ID works the same way for archived and active keys.